# Questions and answers: usage and fallback under automatic resuming

These answers concern Claude SDK calls that enable Resumable Messages and resume automatically. Resumable Messages is a Claude API beta, turned on with the `resumption-2026-10-08` header, in which a paused turn is continued with a resumption token.

*A turn took several requests. Which of them does `usage` describe?*
All of them. With automatic resuming, `usage` holds the turn's total.

*Does that change if two models served the turn?*
Yes. `usage` then covers the model that served last. To see every model's share, read `usage.iterations`.

*Can the SDK's fallback middleware stay in place?*
No. A request that enables Resumable Messages gets an error from the middleware, and automatic resuming does not work with it. Server-side fallback is the alternative wherever it is available.

*At what point in a turn can server-side fallback happen?*
On the first request only. The resuming requests that the SDK sends afterward cannot fall back on the server.

*What comes back when a resuming request fails?*
The call returns that request's error. No token comes with it, so you start the turn again.

*Why is `content` empty on a returned turn?*
A turn that reaches your limit, or that has no token, is returned as it is. `content` can be empty in that state, and an incomplete block appears in `incomplete_content`.

*Do batch requests resume automatically?*
They do not. The Message Batches API and token counting are both excluded, as are requests where `thread` (C# and Go: `Thread`) is set without the SDK's thread helper.